**Archiving a Claude project instead of deleting it**

Archiving is the option to choose for a classic Claude project that you might need again. An archived project keeps its project knowledge, members, and permission levels, its conversations stay accessible, and everything returns exactly as it was when you unarchive it. Deleting works differently: it permanently removes the project together with its chats, files, and instructions. Note that archiving doesn't revoke anyone's access; to do that, remove the person in the project's sharing settings.